**Q: `APIKey` or `ApiKey` in anthropic-sdk-java?**

`ApiKey`. The REVIEW.md of the Anthropic SDK for Java repository sets casing rules for new hand-written public names, parameters and options in PascalCase and camelCase. An initialism must be written like a word, as in `ApiKey`, `AwsClient` and `UserId`. A product name that isn't an initialism must keep its capitals, as in `GitLab`. Reviewers report a word in the wrong case as Important, with two exceptions: the name overrides or implements an existing one, or it is the same option on another client. In those cases the casing is not flagged under this rule.